Optimizing costs without giving up capability for complex scenarios is the benefit Anthropic claims for one particular combination of agent patterns. Routine work stays with simple agents, and a sophisticated multi-agent system comes into play when one of those agents meets an edge case and triggers it automatically. Anthropic's Building Effective AI Agents guide lists this design among its hybrid patterns under the name "single agents with multi-agent escalation."